Prior-art search, claim mapping and patent drafting in Claude can draw on patent and non-patent literature, legal texts, SEP technical standards and the open web by way of the Solve Intelligence MCP connector. General legal inquiries, analysis over Vault projects and research questions limited to select knowledge sources are supported by the Harvey connector. Anthropic's article "Claude for the legal industry" places these two in its category of legal AI assistants.